**Giving each research worker a separate context window**

Parallel research workers each get a context window of their own when every worker builds a new message list holding only its assigned facet and passes back just its findings. Anthropic's example does this with an awaited call on the `AsyncAnthropic` client, equipping `claude-sonnet-5-5` with the `web_search` and `read_document` tools and setting `max_tokens=4096`:

```python
    messages = [
        {"role": "user", "content": f"Research: {facet}"}
    ]
    response = await client.messages.create(
        model="claude-sonnet-5-5",
        max_tokens=4096,
        messages=messages,
        tools=[web_search, read_document]
    )
    return extract_findings(response)
```

The function containing this code is `research_subagent(facet: str)`, from Anthropic's January 23, 2026 article "Building multi-agent systems: When and how to use them."